The day after Hugo rolled out a new build of his company's security sensor package, installs inside Claude's virtual machine (VM) began failing. He has spent an hour rereading device management settings that worked the week before.

Claude Desktop's `lam_vm_edr_extension_install_failed` event points elsewhere. This EDR (endpoint detection and response) install event shows `edr_outcome_kind` as `refused_guest`, meaning the VM declined and the install script didn't run. For this kind, the step is to check the package and its signature with the vendor. Common values of `edr_outcome_reason` are:

- `signature_file_missing`
- `signature_invalid`
- `signature_expired`
- `vendor_unknown`
- `script_missing`

Hugo pulls the reason from his OpenTelemetry collector and brings it to the vendor. Device management settings are the place to look for a different kind, `refused_host`.